**I assumed Claude for Manufacturing report pages stretch to fill the whole browser window. Is that how the outer container works?**

No, the width is capped. In the plugin's artifact style guide, the outer `.page` container is a flex column limited to `max-width: 900px` and centred with `margin: 0 auto`. The panels inside it are spaced by `gap: 1.25rem`, and the container has `padding: 2rem 1.5rem`:

```css
.page {
  display: flex;
  flex-direction: column;
  gap: 1.25rem;
  max-width: 900px;
  margin: 0 auto;
  padding: 2rem 1.5rem;
}
```

On a wide monitor, then, a morning production report or data quality report sits as a single centred column of stacked panels.